**Q: Is it one cache marker per Claude request, or can I use several?**

Several. A single request can hold up to four prompt cache breakpoints in total, each one a `"cache_control": {"type": "ephemeral"}` field marking a point up to which Claude caches its work. The four are counted across the request, wherever you place them: tool definitions, the system prompt or message blocks.

Having more than one gives you fine-grained control over what gets cached, based on which parts of your application's requests change. You might put one on the last tool, one on the system prompt and one in the messages. Claude receives tools, system prompt and messages in that order, so each breakpoint covers a longer stretch than the one before it.